**Where Claude can hold off until a subagent reports**

Getting a subagent's result before Claude moves on depends on where Claude Code is running. Under `claude -p` or the Agent SDK, Claude may decide to wait, or do so at your request. Interactive terminal sessions, VS Code and local desktop app sessions behave differently: waiting becomes possible only once background tasks are disabled or a default-on setting is switched off. That setting is fork mode, controlled by `CLAUDE_CODE_FORK_SUBAGENT`.